A project manager noticed that Claude had looked something up in Linear during a chat without showing the usual permission prompt. Her administrator wanted that one prompt back.

For third-party (3P) deployments, Claude Desktop v20.3155.1 (2026-12-24) changed the read-only tools of Microsoft 365 and some other known connectors, such as Slack and Linear: in chats and tasks, they run without asking. To have Claude ask again, the administrator sets the tool to `ask` in `toolPolicy`. This works tool by tool and suited his case. A broader option exists:

```
mcpPersistentAlwaysAllowEnabled: false
```

It makes Claude ask for all of these tools, but it also ends the approvals that people have saved. He chose `toolPolicy` so that those saved approvals stayed.